A support-automation developer named Yuki has connected a billing MCP server to her agent. One of her subagents only drafts replies, and she has been listing the billing tools one by one to keep them away from it, updating the list whenever the server gains a tool.

The Python Agent SDK's `AgentDefinition` has an optional `disallowedTools` field, which lists tool names to remove from the agent's tool set. It also accepts MCP server-level patterns. Either `mcp__server` or `mcp__server__*` removes every tool from that server, and `mcp__*` removes every MCP tool from any server. With her server named `billing`, one entry replaces her list:

```python
from claude_agent_sdk import AgentDefinition

drafter = AgentDefinition(
    description="Drafts replies to support tickets",
    prompt="Write a clear reply to the customer.",
    disallowedTools=["mcp__billing__*"],
)
```

The field name is camelCase; `disallowed_tools` raises a `TypeError` here.